The inventory-planner skill in Anthropic's small-business plugin drafts purchase orders (POs) and vendor emails, but it tells Claude to hold both until the owner gives an explicit yes. POs commit money, and vendor emails go out under the owner's name and spend goodwill. Before asking for approval, Claude is to state the vendor, the line items and the total.